After two days of fighting an error in her spatial transcriptomics analysis, a staff scientist named Amara decided to report it. Her first draft said only that training crashed and quoted the last line of the message. She wondered what else someone would need from her.

The error came from scvi-tools. According to the scvi-tools troubleshooting guide in Anthropic's bio-research plugin, an issue report should include four things: the scvi-tools version, the Python version, the full error traceback (the entire chain of calls that Python prints with the error) and a minimal reproducible example (the smallest code that still triggers the problem). The scvi-tools version comes from `scvi.__version__`:

```python
import scvi

print(f"scvi-tools: {scvi.__version__}")
```

Amara's draft had none of the four. She added both version numbers, pasted the whole traceback, trimmed her script to the lines that failed, and posted the report at https://github.com/scverse/scvi-tools/issues.